**Contraception and pregnancy testing criteria (clinical-trial-protocol skill)**

The clinical-trial-protocol skill in Anthropic's anthropics/healthcare repository requires two separate contraception inclusion criteria. The first concerns women of childbearing potential (WOCBP): it defines the term, names acceptable effective methods and sets how long contraception lasts during and after the study. The second requires males whose partner is a WOCBP to use effective contraception for a specified duration. One more criterion, on pregnancy testing, says WOCBP must test negative within a set number of hours before the first dose, with serum or urine testing specified.